Claude Platform on AWS and the Claude API handle `anthropic_external_key` differently in the Anthropic Terraform provider. On Claude Platform on AWS, declare the key resource and set `external_key_id` on an `anthropic_workspace`; the attachment itself checks the key. On the Claude API, apply the key resource by itself, validate the key, and only then set `external_key_id`. Which path applies is decided by the platform your provider block uses, regardless of where the key lives. An attached key can't be detached or replaced.